Last quarter, engineer Ingrid built an order-history page from a mockup that showed six neat rows. Halfway through she had to stop and ask what appears when a customer has no orders, when the request fails, and when a wholesaler has four thousand. This time she wants the answers up front.

When the mockup is a Claude Design prototype headed for Claude Code, those questions belong before the build starts. Ask Claude for the empty, error and loading states first. A new state is a larger change, so the request goes in the conversation, and each state can be put on its own artboard next to the current screen. Then ask how the screen behaves with very little data and with far more than expected. These steps make the design easier to build from.